# Glossary: five terms for self-hosted sandboxes in Claude Managed Agents

Self-hosted sandboxes, part of the Claude Managed Agents beta, run an agent's tool calls on machines you control while Anthropic runs the agent itself.

**Work item.** The queued form of a session. An environment of type `self_hosted` behaves as a work queue, and whenever you create a session that targets it, Anthropic adds that session to the queue as a work item.

**Environment worker.** The process that serves the queue by claiming work items. You run it on your own infrastructure. The `ant` CLI and the Python, TypeScript and Go SDKs each include a prebuilt one, and sandbox providers such as Cloudflare, Daytona and Modal publish guides for their platforms. The exception is Claude Models on Google Cloud (Anthropic managed), where you write the worker yourself against the Environments Work endpoints.

**Environment key.** On the Claude API, the credential that authenticates a worker to its queue. It looks like `sk-ant-oat01-...` and is exported on the worker host as `ANTHROPIC_ENVIRONMENT_KEY`.

**Claude API key.** The second credential in a Claude API setup, held in `ANTHROPIC_API_KEY` on your own machine. It creates sessions and reads queue stats. Never place it on the worker host, since the agent's tool calls run there and could read it.

**`workers_polling`.** A field in the environment's work stats. A value of 1 or more confirms that a worker is connected. Java and PHP spell it `workersPolling`, and C# and Go spell it `WorkersPolling`. The Python SDK reads it this way, from your own machine and with the Claude API key rather than the environment key:

```python
import anthropic

client = anthropic.Anthropic()
environment_id = "env_..."

stats = client.beta.environments.work.stats(environment_id)
print(f"workers_polling={stats.workers_polling}")
```